On his first week at a freight-booking startup, Oleg gets a ticket that reads only: "Let our Claude assistant use the partner's hosted tools." He wants a checklist before he touches anything.

The partner runs a remote MCP server, meaning a server that offers remote access to services and tools through the MCP protocol. From the Claude API, such servers are reached with the Anthropic MCP connector API. Connecting takes three steps:

1. Review the documentation for the specific server he wants to use.
2. Ensure he has the necessary authentication credentials.
3. Follow the server-specific connection instructions provided by the company that runs it.

One check belongs ahead of the connection itself. Oleg should review the server's security practices and terms, and go ahead only if the startup trusts that server.